**Q: Anthropic's cost comparisons show Claude solving over 90% of SWE-bench Pro. Can I put that next to the public leaderboard in my slides?**

No, those scores can't be compared with the public leaderboard. SWE-bench Pro is Scale AI's benchmark of long-horizon software engineering tasks, and Anthropic's cost and score measurements for the Claude Platform use a 482-problem subset of it. The problems were selected for compatibility with Anthropic's evaluation harness.

The Claude Opus 5.5 system card isn't a valid comparison either. Its SWE-bench Pro results come from runs at `max` effort on a different problem set. Use the subset figures as a guide to how models and effort settings compare in Anthropic's measurements, then confirm the comparison on your own tasks.